**The `llm` grader in Claude Code plugin evals**

`llm` is the rubric-based grader type in suites run by `claude plugin eval` (Claude Code v2.1.269 or later). Its options are `criteria`, the rubric, and `focus`, the part of the run that the judge looks at. A judge model casts three votes, and the grader passes when at least two of them are PASS. When the grader is a `.md` file under `graders/`, the body of that file serves as the criteria. Judge calls are real model calls that count against the plan's usage or the API bill.

```markdown
---
type: llm
focus: last_message
---
The reply names the failing test and proposes a fix.
```